**Decision guide: does the Grafana Cloud plugin for Claude match the job?**

The checks below compare common needs with what the Claude plugin marketplace listing for the Grafana Cloud plugin states.

**The work is observability on Grafana Cloud.** This is the plugin's stated purpose. The listing describes it as an MCP (Model Context Protocol) server for Grafana Cloud observability with AI assistance.

**A local install is unwelcome.** According to the listing, the server is hosted and the plugin comes with "no local installation required."

**Questions will be asked in ordinary language.** The plugin includes a component called `grafana-cloud-mcp-tools`, and natural-language questions to Grafana Assistant are among the uses that its description names.

**Something needs to be investigated.** Observability investigations are the other use that the listing names for `grafana-cloud-mcp-tools`.

**Help is needed with getting connected.** The stated role of `grafana-cloud-mcp-tools` is to "Connect to and use the Grafana Cloud MCP server effectively". The topics that it covers include setup and OAuth authorization, so both of those connection steps fall within its scope.

A person whose needs match these checks can use the "Add to Claude" link on the Grafana Cloud listing at https://claude.com/marketplace/plugins/grafana-cloud-mcp. The link opens in a new tab.